**Q: To keep deployment simple I was going to leave all my Zoom Rivet modules on one port. That's harmless, isn't it?**

It isn't safe to assume so. The Zoom plugin's rivet-sdk skill notes that in Rivet's sample patterns each module runs its own receiver port, the port where that module receives webhooks. It warns that if multiple modules share one port by mistake, webhook routing and verification behavior can break in non-obvious ways, so the cause may be hard to spot. The skill's guidance for multi-module apps is to assign unique ports and to have the Zoom Marketplace endpoint URL target each module's receiver port.